Does deploying an MCP tunnel in Claude Enterprise settle every security question about the MCP servers behind it? No. A tunnel protects some things and leaves others remaining, so it should not be treated as complete protection on its own. A reviewer who wants to see where that line falls, with the protected items on one side and the remainder on the other, consults the reference that Anthropic calls the "Security model" for these tunnels.